Full customization is the case in which a self-built agent loop makes sense, according to Anthropic's Applied AI team. The team contrasts it with more predictable, less complex agentic workloads, where keeping a harness optimized through model and product changes grew tedious. In a self-built loop, the application asks the model for its next step, executes the tool, returns the result and starts again, all inside scaffolding that the developer builds, deploys and may have to tune as models evolve. This was what making an agent involved with only the Claude API.